Setting up server-side fallback for refused Claude API requests raises several questions. What is allowed in the configuration? How are the settings for each attempt resolved? What happens when other platform features are in use? All three concern one request field on Claude Platform, named `fallbacks`, and the answers are grouped under Server-side fallback requests in the reference.